`include_archived=true` is the parameter that brings archived records into a listing of vaults or credentials in Claude Managed Agents, where vaults are a beta feature. A vault is the collection of third-party credentials associated with one end user. If the parameter is omitted, a list call leaves out every archived vault or credential. In either case the results are paginated and ordered newest first, so the most recent records are at the start and older ones follow on later pages.